If your organization uses customer-managed encryption keys or keeps its data outside the US, some bundle changes may not be available to it, and these are only examples of affected organizations. Bundles hold what Claude needs in a Slack channel, such as credentials and allowed or blocked domains. Your Anthropic account team can tell you what yours is able to change. The limitation applies to bundle management through the Claude Tag API, which is in beta for Claude Enterprise plans.